**Listing the people behind unassigned Claude usage**

Part of the month's usage belongs to no department, and a manager wants to know whose it is. Starting from a beta Usage and Cost Analytics API request grouped by `tags.claude_apps[cost_code]`, available to eligible Claude Enterprise organizations, two edits answer the question. The grouping changes from the tag to `actor`, and the request gains an empty-value `claude_apps` filter, which in a URL is written as follows:

```
tags[claude_apps][cost_code][]=
```